JWT-only authentication, direct access to raw data, and support for Windows, macOS, iOS and Android describe the Zoom Video SDK. A different profile applies when a JWT must be paired with an OBF or ZAK token for external meetings, when raw data stays out of reach until `StartRawRecording()` is called, and when the platform is Linux only: those traits belong to the Zoom Meeting SDK for Linux. The Zoom plugin's `meeting-sdk/linux` skill, published in the anthropics/knowledge-work-plugins repository, sets out these differences in its comparison of the two SDKs.